"A quickstart to measuring the return on your Claude Code investment" is a guide written by Kashyap Coimbatore Murali and published as `claude_code_roi_full.md` in the anthropics/claude-code-monitoring-guide GitHub repository. It walks through setting up observability for Claude Code using OpenTelemetry metrics. The coverage runs from configuring Prometheus, the system that collects and stores the metrics, through to automated reporting. Its stated aim is to let engineering leadership make data-driven decisions about their investment in AI tooling.